**Amazon Bedrock caller types and OpenTelemetry spans (Anthropic C# SDK)**

IAM user and root user are caller types for Amazon Bedrock that the Anthropic C# SDK added in version 13.22.0, released on 2026-12-16. OpenTelemetry spans produced by the SDK's client gained a new piece of information two days before that, when version 13.21.0 (2026-12-14) added the refusal category to them.